**Too many files for one Claude context window. Which model combination gave the best value when Anthropic tested that kind of job?**

Split the work into parts and give each part one session or one subagent. On Anthropic's internal defect-search benchmark, Claude Opus 5.5 as the orchestrator with Claude Sonnet 5.5 subagents scored about the same as one Claude Opus 5.5 session per part at default effort, and it cost about a third less.

Moving up to Claude Fable 5.2 as the orchestrator, in place of Claude Opus 5.5, added 19% to the cost and left the score about the same. You can build the orchestrated version with multiagent orchestration in Claude Managed Agents, where the orchestrator and each subagent have their own model.